The `multiagent` roster on the planner agent in the road trip planner quickstart (anthropics/claude-quickstarts) lists the agent that the planner may hand work to, and so grants it the ability to request a review. When to use that ability is decided by the planner's own system prompt. Per the README, the planner, configured on `claude-sonnet-5`, sends a new day-by-day itinerary for review but not a quick factual answer. Sending the draft is neither a tool call nor an app request, and the thread events are its only trace.